**AngelList plugin for Claude: which tools handle documents?**

Two of the tools in its Claude marketplace listing are named for documents:

```
get_document
download_document
```

The plugin is built on AngelList MCP and aimed at fund managers, and documents are one of the things its listing says can be queried across every vehicle, along with capital accounts and distributions. AngelList's listing also tells users to ask for the underlying document when they want to verify an answer. The listing gives only the names of these two tools, without parameters or an explanation of how they differ.